**Why one facilitator can run any breakout room**

Learning a single agent-assembly exercise in `anthropics/agent-sdk-workshop` is enough preparation to facilitate any room. The Python Claude Agent SDK workshop achieves this through symmetry among its breakouts, the exercises under `02-breakouts/`. Whatever the use case, the folder contains a `config.py`, a `run.py`, a `README.md` and a `data/` directory. Execution is common too, because each breakout relies on one runner, the one kept in `_shared/`.